**When last-resort compaction is skipped**

Last-resort compaction is what Claude Code does on `Prompt is too long` when it can't summarize any whole exchange: it keeps your newest prompt word for word and summarizes what came before, or summarizes the whole conversation if it doesn't end with your prompt. Claude Code skips this recovery when the content it would carry forward holds no model reply and less than about 1,000 tokens of your own text. A short retry sent after an oversized paste is an example. Run `/clear` to start fresh.